# Worked example: an in-house search endpoint for Claude Desktop on 3P

A company runs its own search service and wants the bundled web search connector of Claude Desktop on 3P to use it on up-to-date Linux and macOS devices. The service routes requests by a tenant header and also expects a token. The administrator writes this `managedMcpServers` entry:

```json
{
  "name": "acme-search",
  "server": "websearch",
  "provider": "custom",
  "customUrl": "https://search.example.com/query",
  "headers": { "X-Tenant": "acme" },
  "headersHelper": "/opt/acme/mcp-auth.sh",
  "platformOverrides": {
    "darwin": { "headersHelper": "/usr/local/acme/mcp-auth.sh" }
  }
}
```

**The endpoint.** The app reads `customUrl` only because `provider` is `custom`. The address has to answer POST requests carrying `{q}` JSON and reply with a `results[]` array.

**The tenant header.** `X-Tenant` is static and not secret, so it fits `headers`, the name → value object for routing and tenant headers. The app sends these to the server's own origin and nowhere else. The token is a credential and is left to the headers helper script.

**The helper.** The company uses `mcp-auth.sh` for other servers too. That works because the script normally runs with `CLAUDE_CODE_MCP_SERVER_NAME` set to the entry's `name`, here `acme-search`. The script double-quotes the variable, matches it against its known names and does not forward it to any other command.

**The macOS path.** Under `platformOverrides`, a web search or remote entry may repeat `headersHelper` and `headersHelperArgs`. The `darwin` override is appropriate here because the entry itself also sets `headersHelper`. The fields `command`, `args`, `env`, `envHelper` and `envHelperArgs` are the ones a local (`stdio`) entry can repeat.